`Globals::tracerProvider()`, from `OpenTelemetry\API\Globals`, supplies the tracer used to wrap an Anthropic PHP SDK call in your own OpenTelemetry span. Get a tracer, start a span, and activate it to obtain a scope. The Claude API call goes in a `try` block, and the `finally` block detaches the scope and then ends the span.

```php
use OpenTelemetry\API\Globals;

$tracer = Globals::tracerProvider()->getTracer('my-service');
$span = $tracer->spanBuilder('summarize_issues')->startSpan();
$scope = $span->activate();

try {
    // Anthropic SDK call goes here
} finally {
    $scope->detach();
    $span->end();
}
```